**I had Claude apps gateway reading secrets from `/secrets` on GKE. Can I reuse the same `gateway.yaml` on Cloud Run?**

The secret references need changing first. In the Google Cloud worked example, GKE mounts secrets as files through the Secret Manager CSI driver, so `gateway.yaml` points at file paths. Cloud Run can't mount several secrets into a single directory. There, `gateway.yaml` itself is mounted as a file, and the remaining three secrets are injected as environment variables.

| Setting | GKE | Cloud Run |
| - | - | - |
| `session.jwt_secret` | `${file:/secrets/jwt-secret}` | `${GATEWAY_JWT_SECRET}` |
| `oidc.client_secret` | `${file:/secrets/oidc-client-secret}` | `${OIDC_CLIENT_SECRET}` |
| `store.postgres_url` | `${file:/secrets/postgres-url}` | `${GATEWAY_POSTGRES_URL}` |

Swap each `${file:...}` reference for the variable in the same row when moving to Cloud Run.